**Q: So is Claude running an image generator when it shows me a diagram in chat?**

Custom visuals in Claude aren't photos or illustrations. Claude builds them using HTML, the same building blocks that web pages are made from. That is why they are interactive and specific to your question rather than static images: you can click buttons or adjust sliders in a visual, and Claude can update it as the conversation continues. The feature is in beta for all Claude users on web and desktop, in chat and Cowork, and the visuals don't render on Claude for iOS or Claude for Android.